An engineer on a sports-statistics writing tool is about to let newsrooms pay for their own Claude usage. He drafts a setup step asking each newsroom to add his servers' addresses to the IP allowlist on its Claude organization, assuming that the payer's settings follow the bill.

They don't. With Linked billing, a beta feature of Claude Platform OAuth, a request billed to a customer still runs in the app operator's organization. The customer's IP allowlist doesn't apply to it, and neither do the customer's zero data retention (ZDR), business associate agreement (BAA), or customer-managed encryption keys (CMEK). He can delete that setup step.

The same rule limits who should be offered the feature: don't offer Linked billing to any customer that needs HIPAA, FERPA, or customer-managed encryption key coverage for this usage.